**Our new logo got rejected on a Linked billing app that was already live. Does it roll back to the old logo and reopen to everyone?**

No on both counts. When Anthropic rejects a change to a live Linked billing app (Claude Platform OAuth, beta), the change remains in effect, so customers keep seeing the new logo. New connections remain restricted to the people on the app's **Test users** list, while customers who already linked stay linked.

Editing the app again doesn't start another review, and you can't republish it yourself. That holds for any app whose status is **Not approved**, including one rejected on its first submission. To request another review, contact Anthropic support.